**Spacing out polls of a long-running Claude batch in Rust**

A batch in the Claude Message Batches API may run for up to 24 hours, so a status loop written with the Anthropic Rust SDK can pause after each look at the status. Sixty seconds between `retrieve` calls gives one check per minute. The project needs one setup command for that:

```sh
cargo add tokio --features time
```

With the feature added, the pause is a single awaited call to `tokio::time::sleep`:

```rust
tokio::time::sleep(std::time::Duration::from_secs(60)).await;
batch = batches.retrieve(&batch.id).await?;
```